**Q: My understanding is that anything built on the Claude Agent SDK loops on its own until the task is finished. Does that hold if I set only a model and a system prompt?**

No. The agentic loop, in which the model calls tools, reads their results and repeats, exists only when there are tools to call. With just a model and a system prompt, the model responds once and is done.

Stage 0 of the guided demo in Anthropic's agent-sdk-workshop repository shows this in Python. It runs `claude-sonnet-4-6` with `mcp_servers={}` and `allowed_tools=[]`, and the model gives a single response with no tool calls.

The SDK still does work for you in that setup. It manages the connection lifecycle, streaming and message parsing.